Adspirer Retail Media Ads, a Claude marketplace plugin, runs Walmart Connect campaigns the same way it runs Amazon Ads campaigns, according to its listing. For Walmart Connect the campaign type is Sponsored Products, running across Walmart Marketplace. These campaigns come with item-level targeting, keyword and bid management, and the same budget pacing and wasted-spend controls that the plugin applies on Amazon Ads.